# Decision guide: limiting where Claude Desktop runs Claude Code

**How do your users sign in?** The choices below are for users who sign in to Claude Desktop with a Claude account. With a third-party provider, SSH sessions, which run Claude Code on a remote machine, start out disabled, and setting `sshHostAllowlist` can enable them. In that case, read the third-party SSH guide before you deploy any settings key.

**What do you want to restrict?** Each choice is a key in Claude Code's managed settings on every user's computer.

| Goal | Setting |
| --- | --- |
| SSH sessions on approved hosts only | List the hosts in `sshHostAllowlist` |
| No SSH sessions at all | Set `sshHostAllowlist` to `[]` in every managed source |
| No local sessions | Deploy `disableDesktopLocalSessions` |
| Approved hosts only, and no local sessions | Deploy both keys |

**Where do the keys go?** If the computer has Claude Code's mobile device management (MDM) policy, use it. Windows computers hold it in the `HKLM\SOFTWARE\Policies\ClaudeCode` registry key, and macOS computers in the `com.anthropic.claudecode` managed preferences domain. The `sshConfigs` key for saved connections goes in the same place.

**Is the allowlist enough?** It leaves some paths to other hosts open. The Claude Code CLI and IDE extensions never read it, and `ssh` commands that Claude runs with the Bash tool fall outside it. An allowed name also carries along whatever destination the `ProxyCommand` setting in that name's `Host` entry, in a user's SSH config, connects to.